A tutoring-content platform for corporate trainers has one client whose request to Anthropic for no data retention is approved and five whose requests are still pending. The routing code needs a rule for where each request goes.

Claude Platform's end-customer application path for zero data retention (ZDR) calls for two workspaces. One has ZDR and carries the traffic of end customers that Anthropic approved. The other has 30-day retention and carries everyone else's. On this path, "eligible" simply means that Anthropic approved the end customer, so having submitted an application doesn't count. The five pending clients must have all their requests to models covered by the vendor's terms sent through the workspace with 30-day retention until Anthropic approves them. Clients who never apply stay there too.